`tunnel-client` and `tunnel-gateway` are the container images of the MCP tunnel stack in Claude Enterprise, and there are no others in the stack. `tunnel-gateway` does double duty: it runs the setup component, and it also runs `mcp-proxy`, the stack's own proxy. `mcp-proxy` is separate from any HTTP forward proxy that your network uses for outbound connections to Anthropic.